Typing "Convert this document into a PowerPoint presentation" or "Create an Excel spreadsheet to track monthly expenses" is enough to have Claude produce a file when the right feature is on. Requests work best when they spell out the desired structure, content and formatting, and new users do well to begin with simple tasks. A generated file may still need checking and refining before it matches exact requirements. The feature that answers such messages is code execution and file creation.